**Decision guide: synchronous or batch requests for Claude Haiku 5.5**

Work sent to Claude Haiku 5.5 (`claude-haiku-5-5`) can travel through the synchronous Messages API or through the Message Batches API. Three questions settle which route fits.

*Is a person waiting for the answer?* Use the Messages API and work on responsiveness. Faster responses come from the choice of model and effort level, from how the prompt is shaped, and from streaming the output. Claude Haiku 5.5 has the fastest comparative latency in the current lineup, though real timings vary with prompt length, output length and thinking effort. Adaptive thinking, in which the model decides when and how much to think, is active unless configured otherwise, and the `effort` parameter (default `medium` on the Claude API) steers its depth.

*Could one response exceed 128K tokens?* The synchronous limit for Claude Haiku 5.5 is 128K output tokens. The Message Batches API raises the ceiling to 300k, but only as a beta and only when the request carries this beta header value:

```
output-300k-2026-03-24
```

The larger limit is specific to batches, so a synchronous call keeps the 128K cap.

*Does cost matter more than speed?* Batch API requests get a 50% discount on both input and output tokens.

| Need | Route |
| :---- | :---- |
| Interactive reply | Messages API, streamed |
| Output above 128K, up to 300k tokens | Message Batches API with the beta header |
| Half-price bulk processing | Message Batches API |

One rule holds on either route: requests to Claude Haiku 5.5 should leave out `temperature`, `top_p` and `top_k`.